Output that never came to match the schema given to the Claude API is to be thrown away, and no tool should be executed on the strength of it. An application can spot this outcome without inspecting the content, because the response's `stop_reason` field, which explains why the model stopped generating, names it directly. The value to look for is `schema_enforcement_failed`, read in the Python SDK from `response.stop_reason`.